A law clinic student may find sources during research that an AI-built roadmap never mentioned, and the tool behind the roadmap treats that as normal: "that's fine, that's research." Its purpose is limited to speeding up the "where do I start" phase. It offers no authoritative citations, makes no promise of completeness, and stands in for neither Westlaw nor the student's own research. These limits are declared by the `research-start` skill of the legal-clinic plugin, which Anthropic publishes in its claude-for-legal repository.